# Five misconceptions about thinking in the Claude Messages API

**"Adaptive thinking always produces a thinking block."** With `thinking: {"type": "adaptive"}`, Claude chooses whether to think at all, and how much. When it skips thinking, the response contains no thinking block, and no value of `thinking.display` brings one back.

**"Hiding thinking text lowers the bill."** The `display` field, whose values are `"summarized"`, `"omitted"`, `"updates"` (beta), and `"titles"` (beta), selects the text inside thinking blocks and nothing else. What Claude generates, what is billed, and the signature are unaffected. The value may also differ between requests.

**"Writing out `"adaptive"` changes caching."** On a model that thinks by default, such as Claude Opus 5.5, sending `{"type": "adaptive"}` and leaving the field out are equivalent in both behavior and caching.

**"A token budget is the better option wherever it exists."** Claude Mythos Preview, Opus 4.6, and Sonnet 4.6 accept both `"adaptive"` and `"enabled"`, the deprecated extended thinking type that uses `budget_tokens`. On these three models, use `"adaptive"`. The case is different on Claude Opus 4.5 and Haiku 4.5, which return a 400 error for `"adaptive"`.

**"If the Models API lists a type, the request will succeed."** The field `capabilities.thinking.types` reports which thinking types a model supports, and code should read each key separately. Support does not guarantee acceptance, because a request can fail for another reason, such as its effort level.